An auto-repair shop owner who does not work with text files asks what form his payroll review will arrive in. The payroll-prep skill in Anthropic's small-business plugin tells Claude to deliver the validated run sheet according to the owner's stored output preference and never to default to a markdown file. Claude finds the setting by checking `Output preference` in the `## Business context` block, following the shared style guide rule in `../../shared/artifact-style.md`. The default is a visual artifact, an HTML page rendered in the house style. If the stored preference is "Best for skill", Claude also uses the visual artifact, because the run sheet is something the owner approves person by person. The shop owner would receive a markdown file if md were his stored preference; with the default in place he gets the HTML page.